Running some coding attempts at `low` effort and others at `medium`, with no subagents, would give about the same result at the same cost as a delegated setup that Anthropic tested on an internal coding benchmark on Claude Managed Agents. That setup lost about 4 percentage points of pass rate (95% interval 1.3 to 7.1) and saved 32% per attempt. It was Claude Opus 5.5 at `medium` with a short delegation prompt and Claude Haiku 5.5 subagents, an option to compare with lower effort first.